**In the Claude Code terminal I hit Shift+Tab to change permission modes. I tried it in the Claude Desktop Code tab and the mode didn't change. Is it broken?**

Nothing is broken. Shift+Tab cycles permission modes in the terminal's interactive mode, but Desktop doesn't use it that way. In the Code tab, press **Cmd+Shift+M** on macOS to open the permission mode menu, then press a number from **1** to **9** to select an item in it. Two related menus have their own shortcuts: **Cmd+Shift+I** opens the model menu and **Cmd+Shift+E** opens the effort menu, and the number keys select items in an open menu there too. On Windows and Linux, substitute Ctrl for Cmd, for example Ctrl+Shift+M.